**how often can i truncate history myself without wrecking thinking**

Every truncation by your own code costs you something, so do it seldom and take a lot out each time. On Claude models with preserved thinking, such as Claude Sonnet 5.6, the thinking in the turns you keep was produced after the old history. Cutting older turns invalidates it, whether you insert a summary that your code wrote or nothing at all, and the request can fail the prefix check with a 400 error.

After a cut, either remove the thinking from the kept turns or send `"drop_block"`. The next cut invalidates the kept turns' thinking again, which is why many small trims are worse than a few big ones. To keep that thinking, have the Claude API write the summary through on-demand compaction, under its conditions for kept thinking.